An IT administrator pushes software to two hundred Windows desktops through a deployment tool that runs as SYSTEM. Before adding Anthropic Sandbox Runtime (srt), she wants to know what its setup creates and whether ordinary users can use it afterwards.

The `windows-install` step, part of srt's alpha Windows support, provisions three things: the `srt-sandbox` local user account that sandboxed commands run as, the `sandbox-runtime-users` local group, and a machine-wide set of Windows Filtering Platform (WFP) filters keyed on the `srt-sandbox` SID.

The account gets a random password, stored encrypted with DPAPI under `HKLM\SOFTWARE\sandbox-runtime`. Because that location is machine-wide, fleet installs running as SYSTEM work. It also means that when one user re-runs the install and rotates the password, the copy other users read is updated.